# Code review: a custom Claude Code theme file

A teammate submitted this draft as `~/.claude/themes/paper.json`. It contains two mistakes.

```json
{
  "base": "white",
  "overrides": {
    "error": "hsl(0,80%,45%)",
    "success": "ansi:cyanBright"
  }
}
```

**Location and filename: fine.** Claude Code keeps custom themes as JSON files in `~/.claude/themes/`. Dropping the `.json` extension gives the slug `paper`, and choosing the theme stores `custom:paper` as the preference.

**No `name`: acceptable.** The fields `name`, `base` and `overrides` are each optional. Without `name`, the label in `/theme` defaults to the slug.

**`base`: needs a fix.** This field names the built-in preset to start from, and `white` is not one of them. The accepted values are `dark`, `light`, `dark-daltonized`, `light-daltonized`, `dark-ansi` and `light-ansi`. Deleting the field would select the default, `dark`, so a light theme has to say `light`.

**`error` color: needs a fix.** Claude Code accepts five color notations: `#rrggbb`, `#rgb`, `rgb(r,g,b)`, `ansi256(n)` and `ansi:<name>`, where the name is one of the 16 standard ANSI color names, such as `red` or `cyanBright`. The `hsl` form is not among them, and invalid color values are ignored. Unknown token names are ignored as well, so check the spelling of keys.

**Short `overrides`: fine.** The object maps color token names to values, and any token it does not list takes its color from the base preset.

The corrected file:

```json
{
  "name": "Paper",
  "base": "light",
  "overrides": {
    "error": "ansi:red",
    "success": "ansi:cyanBright"
  }
}
```